**I've been passing the total Y+U+V byte count as `frameLength` to Zoom's `sendVideoFrame` on Windows. Is that what it expects? And must the U and V pointers always be set?**

According to the Windows Send Raw Video example in the partner-built Zoom plugin (anthropics/knowledge-work-plugins), `frameLength` is the size of the Y plane alone, width × height. The `uBuffer` and `vBuffer` arguments, which carry the U and V color planes, can be `nullptr` for frames in NV12 format. The last argument, `rotation`, takes 0, 90, 180 or 270. The example annotates these Zoom Video SDK parameters as follows:

```cpp
char* uBuffer,         // U plane (can be nullptr for NV12)
char* vBuffer,         // V plane (can be nullptr for NV12)
int frameLength,       // Y plane size (width * height)
int rotation           // 0, 90, 180, 270
```